An inventory of all Compliance Access Keys set up for your parent organization does not require a loop over the linked organizations. Reading the effective settings of any one of them gives the whole set, since the result does not depend on which linked organization is the target. A key made for one organization is the exception and lists that organization's keys alone. In Anthropic's Compliance API, this inventory is the `api_keys` array of the effective organization settings response.